**Design note: how Claude for Teachers divides responsibility for data**

Claude for Teachers, Anthropic's offering for US K-12 educators, assigns two roles. Whoever creates the account is the "Controller": that person decides how the submitted data is used and may access or delete it whenever they choose. Anthropic is the "Processor", handling the data on the Controller's behalf, only as instructed, and in order to provide the Claude service.

**Limits on use.** Inputs and outputs are not used to train Anthropic's models. Educators retain every right to their inputs and own the outputs. Student data stays under the control of the teacher or district and serves only to provide the service. Anthropic neither sells nor shares it, and it isn't used for advertising, for marketing or to build a profile of a student.

**Contact with families.** Anthropic collects no student data directly from students. When a student or parent makes a request about their information, Anthropic forwards it to the teacher or district to handle and helps with the response.

**Oversight of the Processor.** Before adding a new subprocessor, meaning another party that processes the data, Anthropic gives advance notice, with 15 days to object. A district can audit Anthropic's controls once a year, and third-party audits and penetration testing take place annually.

**Ending the processing.** A teacher can delete chats from the dashboard at any time. When a district leaves Claude, Anthropic returns the district's data on request and removes its own copies within 30 days, unless the law requires retention.